**Lecture excerpt: the SDK as the layer in the middle**

"Let's take today's topic from the outside in. Anthropic's Python and TypeScript SDKs have two beta toolset classes, one for the browser use tool and one for the computer use tool.

On one end sits Claude. Its way of working depends on the tool. Give it the browser use tool and it deals with webpages: it navigates, it reads, it interacts. Give it the computer use tool and it gets screenshots of a desktop, then acts through the mouse and keyboard.

On the other end sits the driver, the component that actually operates the browser or the desktop. The SDK doesn't supply it; you do. You can take one from a provider, or write your own.

The SDK connects the two ends, and I want you to remember what it does in each direction.

Going toward the driver, it runs whatever checks you configured. Two examples are a URL policy, which applies to the `navigate` action, and an approval callback. Each call that passes is sent on to your driver. A call that doesn't pass isn't forwarded.

Coming back, the driver returns something for the call it handled. The SDK takes that return value and builds the `tool_result` from it.

A student asked last week whether the driver has to format tool results. Look at the division of labor again: the driver operates the browser or desktop and returns what it has, and constructing the `tool_result` is the SDK's job. Someone else asked who decides which checks run. You do, by configuring them on the toolset, and the SDK runs them before the driver is involved."